**Why a discounted customer hits the limit while the bill is lower**

Suppose a customer with a negotiated discount allows a linked app $200 USD per month, then sees refusals while the bill for that usage is still under $200 USD. The mismatch comes from measurement: the monthly limit adds up token costs and web search fees at list prices, with no discount subtracted. What is counted and what is billed need not match. This list-price counting is how an app's spend cap works in Linked billing (beta) on the Claude API.